A hair salon owner keeps her bookings in GoHighLevel and spends her evenings looking at the week ahead, shifting clients around and chasing people who never turned up. She wants to handle this by asking Claude in ordinary sentences.

Appointment Booking for GoHighLevel, a MakeBox plugin listed in the Claude marketplace, covers these jobs. It shows her GoHighLevel week, finds free times, and books, moves or cancels appointments after she approves. It also confirms tomorrow's visits, lists no-shows and blocks time off in her calendars.

To start, she opens the plugin's page at claude.com/marketplace/plugins/appointment-booking-for-gohighlevel and selects "Add to Claude". Bookings, moves and cancellations then wait for her approval before they are made.